When a written-in list of models and Anthropic's models overview page (https://platform.claude.com/docs/en/about-claude/models/overview.md) disagree, the fetched page wins. That rule accompanies a list of four IDs given as the current public models, namely `claude-haiku-4-5`, `claude-fable-5-1`, `claude-sonnet-5-5` and `claude-opus-5-5`. Both the list and the rule come from the Claude Cookbooks `model-check` command, which Claude follows to confirm that a pull request's model references are public ones.